**I assumed the iMessage channel for Claude Code would need pairing like Telegram and Discord. How does it decide who gets through?**

It doesn't build its sender list by pairing. Telegram and Discord bootstrap their allowlists that way, but the iMessage channel works differently. At startup it detects your own addresses from the Messages database and lets those through automatically. Anyone else has to be added by handle.

For context, a channel is an MCP server that pushes events, in this case chat messages, into a Claude Code session. The iMessage implementation is under `external_plugins/imessage` in the `anthropics/claude-plugins-official` GitHub repository. It's part of the channels research preview, which Team and Enterprise organizations must explicitly enable.